An architecture studio sends 20 employees to site visits, and its office assistant must report who went over their spending limit. Built with traditional tool use, the check takes 20 separate model round trips and pulls thousands of expense line items into Claude's context along the way.

Programmatic tool calling on Claude Platform shrinks that job. Claude writes a single script, run in a code execution container, that performs all 20 lookups, filters the results and returns only the employees who exceeded their limits. What Claude has to reason over drops from hundreds of kilobytes to a few lines.

The developer makes two changes to the request. The code execution tool goes into `tools` at version `code_execution_20260120` or later, and the expense lookup tool gets `"allowed_callers": ["code_execution_20260120"]`. The model must support the feature, as `claude-sonnet-4-6` does and Claude Haiku 4.5 does not.